**Q: I'm building error handling around the project tag keys list call. Are there endpoint-specific errors, and where do I read the code from?**

Besides the general HTTP errors that any method can return, List Project Tag Keys (`GET /v1/organizations/apps/project_tag_keys`) has two specific codes: `cmek_key_disabled`, with HTTP status 400, and `sandbox_egress_restricted`, with HTTP status 403. Read the code from `error.details.error_code` in the response body. Checking that field matters because status alone can be ambiguous: sending a `page` cursor with a different `include_archived` value than the previous request also returns `400`. Handle `404` too, which comes from a missing beta header or an organization without project tags access. The Admin API for project tags is in beta for eligible Claude Enterprise organizations.